The supported-model list for Claude Managed Agents (beta) names the model IDs that can power an agent. Opus has seven entries: `claude-opus-5-6`, `claude-opus-5-5`, `claude-opus-5`, `claude-opus-4-8`, `claude-opus-4-7`, `claude-opus-4-6` and `claude-opus-4-5-20251101`. Sonnet has four: `claude-sonnet-5-6`, `claude-sonnet-5-5`, `claude-sonnet-5` and `claude-sonnet-4-6`. Mythos also has four: `claude-mythos-5-2`, `claude-mythos-5-1`, `claude-mythos-5` and `claude-mythos-preview`. Fable has three: `claude-fable-5-2`, `claude-fable-5-1` and `claude-fable-5`. Haiku has two: `claude-haiku-5-5` and `claude-haiku-4-5-20251001`.